The canva-creator skill in Anthropic's small-business plugin gives Claude two main ways to show Canva designs to a business owner, plus a fallback. Claude can let the native Cowork carousel render the tool result automatically, or it can export each design via `POST /exports` and embed the permanent export URL. The final fallback is a link to the design's permanent edit URL:

```
https://www.canva.com/d/{design_id}
```